`owid` is the single skill included in the Our World in Data plugin in the Claude marketplace. The listing shows it under "What's included" and labels it a Skill. It searches the charts, explorers and articles that Our World in Data has published, fetches the data and metadata behind them, embeds charts, and cites the original sources.